Brex appears in Anthropic's article "Building AI agents for startups" (November 3, 2025) as an example of AI agents breaking the tradeoff between speed and quality. Anthropic reported that Brex hit 94% compliance rates, compared with an industry standard of 70%. It did so, the article said, while automating 75% of transactions and saving its customers $56.5M annually.